**Practicing on something safe first**

Priya leads a platform team whose product sends requests through a router to several specialist agents. She wants to learn how to simplify that design, but she would rather rehearse on something small before touching her own system.

Anthropic's single-agent-loop-kit repository on GitHub ships an example for this purpose, `examples/support-desk`. The kit helps move a multi-agent system, meaning a router or orchestrator in front of specialist subagents, toward one agent loop that loads skills and tools on demand. The example is a small multi-agent system that actually runs, and it exists so people can try the kit on it. It plays the support desk of Tamberwick Home, and everything about that company is made up. Priya should keep in mind that the kit is a reference implementation that is not maintained and does not accept contributions.